**If a chat session has ten user messages, do they all draw from one shared `task_budget`?**

Not as one pool. A task budget (Claude API beta, header `task-budgets-2026-03-13`) covers one agentic turn, also called an agentic loop: everything Claude does in response to one user message that carries no tool results. A turn can span several requests. Each new user message without tool results starts a new turn with a fresh budget, including a follow-up sent after the budget ran out:

```json
{ "role": "user", "content": "Continue." }
```

One caveat matters for long sessions: today, the countdown still counts earlier turns' history while that history remains in the context. By the tenth message, the earlier turns still in context count against the new budget.